**Reference card: the three gateway formats and their URLs in self-hosted Claude Managed Agents**

When `inference.provider` is `gateway`, a self-hosted Claude Managed Agents server sends model calls to a model gateway that you run. Two settings must agree with each other. `inference.gateway.format` says which request format the gateway accepts, and `inference.gateway.url` gives its route.

| `format` | Fits a gateway that accepts | Rule for `url` |
| --- | --- | --- |
| `anthropic-messages` | Claude API requests, but with short-lived tokens, a credential in another header, or its own model IDs | The whole URL of the Messages route, with no `{model}` |
| `bedrock-invoke` | Amazon Bedrock's InvokeModel format | The model route, `https://`, ending in `/invoke` |
| `vertex-raw-predict` | The `rawPredict` format of Claude Models on Google Cloud (Google managed) | The `rawPredict` route, ending in `/{model}:rawPredict` |

The placeholder `{model}` marks the spot where the server inserts the model ID. It appears in the Bedrock and Google formats, and it is absent from the Messages format.

```yaml
# anthropic-messages
url: "https://llm-gateway.example.com/v1/messages"

# bedrock-invoke
url: "https://llm-gateway.example.com/v1/model/{model}/invoke"

# vertex-raw-predict
url: "https://llm-gateway.example.com/v1/projects/my-project/locations/global/publishers/anthropic/models/{model}:rawPredict"
```

Each format pairs its URL with `model_map`, which translates an agent's model ID to the gateway's ID. Under `anthropic-messages`, the target can be a name of the gateway's own, as in `claude-opus-5-6: "corp-claude-opus"`. Under `vertex-raw-predict`, a target can't contain a colon.

The Google format changes the request shape only, not the authentication. The `credentials` block stays as it is, and the server presents the gateway's own credential without obtaining a Google one.